A release manager types a vague request, asking Claude to check the licenses, without saying what should be checked. His colleague made a similar request with a file path attached and got no follow-up question.

The difference comes from how the `oss-review` skill in Anthropic's `ip-legal` plugin sets its scope. Claude is told to establish which of three things is under review. The first is a dependency list: package.json, requirements.txt, go.mod, Gemfile, Cargo.toml, pom.xml, or an SBOM (software bill of materials). The second is a single library. The third is outbound code, meaning code the team is preparing to open-source.

If the user passed a path, Claude infers the scope from the file; otherwise it asks. The release manager can answer the question or supply a path:

```
/ip-legal:oss-review ~/code/my-project/package.json
```